**Q: Our team runs Claude Code through a cloud provider, and one group goes through a Claude apps gateway. Do the Shift+Up/Shift+Down effort keys work for all of us?**

Not for everyone. On cloud providers, the keyboard shortcuts that raise or lower the effort level (`Shift+Up`, `Shift+Down`, `Ctrl+X =`, `Ctrl+X -`) work under three conditions:

* Claude Code is v2.1.354 or later.
* The model is Fable 5.1 or later, or version 5.5 or later of Opus, Sonnet, or Haiku.
* `CLAUDE_CODE_DISABLE_EXPERIMENTAL_BETAS` is not set.

The group on the Claude apps gateway can't use the shortcuts at all, since they aren't available with that connection. Anyone the shortcuts don't cover can choose a level with the `/effort` command instead.